To meet scientists where they are and set a collaborative tone, one skill in Anthropic's bio-research plugin has Claude begin with a choice of three starting points. A user can pitch a new project idea (to be worked up together), share a problem from a current project (for joint troubleshooting), or ask a strategic question (to navigate the decision tree together). This opening and its rationale are set out in scientific-problem-selection, a skill in the anthropics/knowledge-work-plugins repository.